For Claude Models on Google Cloud (Anthropic managed), the recommended SDK version in every language is the latest release. That advice comes with a warning for existing codebases. The newest major versions of the SDKs send API version `2026-10-21`, and this API version rejects some requests that older code sends. Code written for an earlier major version may therefore need migrating. The clients for this platform are in beta.